**If I create a session directly against a Managed Agents deployment that has a cron schedule, the resulting run is still labelled "schedule", isn't it?**

No, that run has the trigger type `"manual"`. The Claude API beta defines `BetaManagedAgentsTriggerType` as what triggered a deployment run, and `"manual"` means that the run was started manually by creating a session directly against the deployment. That matches the case you describe.

The value `"schedule"` has a different meaning: the run was fired by the deployment's cron schedule. Because the type describes the trigger of the run itself, a run begun by direct session creation falls under `"manual"`. These two strings are the only values of `BetaManagedAgentsTriggerType`.